Farah is writing tests for a service that registers her university lab's buckets with Anthropic. Her mocks cover only success and HTTP 400, and a reviewer asks whether any other status can come back.

It can. The service calls Create External Storage, the Claude API's beta endpoint `POST /v1/organizations/external_storage` (sent with `anthropic-beta: efs-2026-10-01`), which registers a bucket in the organization's own cloud account. Beyond its six 400 codes, it has three codes with other statuses, each appearing in `error.details.error_code`:

| HTTP status | Code |
|---|---|
| 403 | `sandbox_egress_restricted` |
| 409 | `storage_already_registered` |
| 503 | `authorization_check_unavailable` |

The 409 means that the organization already has undeleted External Storage for that bucket. Farah adds a test for each of the three rows, plus one for the general HTTP errors that any method can return.